Claude Desktop on 3P, which is Claude Desktop configured to send model inference through a third-party provider such as Amazon Bedrock, Google Cloud's Agent Platform, or Microsoft Foundry, is billed by the cloud provider. The organization pays for the tokens it uses. Seat licenses are not part of this model, so an organization moving over from Claude Enterprise has none to buy for Claude Desktop on 3P.